# Runbook: the nightly local session export raised an alert

**Scope.** This job reads transcripts of local sessions (sessions that run on users' machines, such as Claude Code in a terminal) through the Compliance API endpoint `GET /v1/compliance/apps/sessions/local/{session_id}/messages`. The endpoint serves Claude Enterprise organizations only, and coverage of some products is in beta.

**Alert: a page held fewer messages than `limit`.** No action is needed as long as the job kept going. The `limit` parameter has a default of 100 and a ceiling of 1,000, yet the server can close a page early once the response hits its size limit. Confirm that the loop sends each `next_page` value back as `page` and exits only on `next_page: null`.

**Alert: 400 after resuming a paused walk.** Compare the current time with the time of the walk's first page. Cursors from one walk stop working 24 hours after that first page. Drop the `page` parameter and begin again. The new walk follows the retention boundary as it stands now, so its contents might not match the earlier attempt.

**Alert: 400 reporting an invalid cursor.** Check two pairings in the saved checkpoint:

1. The session ID. A cursor works only for the session it was issued for.
2. The sort order. Oldest first is the default, and `order=desc` flips it. A cursor taken from an oldest-first walk is rejected if the resumed request adds `order=desc`.

**Alert: 503.** One cause is tags, the labels users attach to a local Claude Code or Cowork session. If the API can't read the tags of a single session, the entire request fails with a 503. Send the request again with backoff.